The AutoRFP.ai connector for Claude is summarized in one line in its Claude marketplace listing: "Search your RFP content library, check live project status, and draft with approved answers in Claude." RFP is short for request for proposal. The summary names three uses, which are searching the library, checking the status of live projects, and drafting with approved answers. The connector requires an AutoRFP.ai account.